Before rolling out a new plugin, an operations analyst at a pension fund has to write a short note listing exactly what colleagues will find inside it. The plugin is Chronograph LP, a Claude marketplace plugin for limited partners (LPs, the investors in private capital funds).

Her inventory has three parts. First come four components:

- `chronograph-cashflow-forecast`
- `chronograph-commitment-pacing-planner`
- `chronograph-gp-meeting-prep`
- `chronograph-look-through-exposure-scan`

Second, Chronograph LP includes agents that carry those same four names, so each name appears twice in the listing. Third, there is one further agent, an orchestrator called `chronograph-lp-analyst`, which covers all four kinds of work end to end. She notes that `chronograph-lp-analyst` is the only name that appears once.